With a deadline approaching, freelance developer Omar hesitates. His client, a podcast network, wants show notes that summarize an episode, highlight key moments and match a strict house style. One prompt through the Claude API would be quick to write, and several connected requests look like needless effort.

Several connected requests make a chaining workflow: a complex task divided into focused steps that run in order. Chaining might seem like extra work, but it often produces better results than cramming everything into a single prompt. The judgment Omar has to make is whether the task is complex enough to benefit from being broken down. His show notes combine several separate requirements, so he has Claude summarize first, select highlights next, and finally revise the text to match the house style.